Users of a sports trivia app think it has frozen whenever the assistant goes off to look something up. The developer wants a "Searching the web…" indicator to appear at the moment the lookup begins.

A streamed Claude Messages API response marks that moment. When the request includes the web search tool (`web_search_20250305`), the search call opens with a `content_block_start` event whose content block has type `server_tool_use`:

```sse
event: content_block_start
data: {"type":"content_block_start","index":1,"content_block":{"type":"server_tool_use","id":"srvtoolu_014hJH82Qum7Td6UV8gDXThB","name":"web_search","input":{}}}
```

The app can show its indicator when `content_block.type` is `server_tool_use` and `name` is `web_search`. At this point `input` is an empty object, `{}`, so the search terms are not yet available; they come in later delta events. The block also has an `id`, such as `srvtoolu_014hJH82Qum7Td6UV8gDXThB`, which the results block refers back to.